**With a key for just one linked org, will I get account-level events like `account_deleted` from the Compliance API?**

No. Account-level activities in the Activity Feed, the ones with a `null` `organization_id`, are returned only to a key for the parent organization. A key for one linked organization receives that organization's copies of sign-ins and sign-outs instead. You can tell a copy is a separate record: it has its own `id`, different from the original's, and its `organization_id` holds the organization it was copied to. Account deletion isn't among the copied types, so reading `account_deleted` calls for the parent key. Copies exist only for activities from December 2026 onward, since they aren't backfilled.